Night-shift staff at a parcel-locker company need a small panel with "stop" and "put away" buttons: halt a runaway bulk job, shelve an agent or a run, retire a workspace. They should not gain general editing rights in the process.

Claude Platform on AWS gives these lifecycle operations their own IAM actions in the `aws-external-anthropic` namespace. Each is a `POST` to a sub-path:

```text
/v1/messages/batches/{id}/cancel           CancelBatchInference
/v1/agents/{id}/archive                    ArchiveAgent
/v1/sessions/{id}/archive                  ArchiveSession
/v1/organizations/workspaces/{id}/archive  ArchiveWorkspace
```

The panel's policy can grant these four without any `Update` action, and an `Update` grant alone would not authorize them. Agents and sessions here are Claude Managed Agents resources. CloudTrail logs `ArchiveWorkspace` as a Management event (control plane), while `CancelBatchInference`, `ArchiveAgent` and `ArchiveSession` are Data events (data plane).